`shouldOverrideUrlLoading` is where an Android app that embeds Zoom Virtual Agent in a WebView applies its URL policy, according to the `virtual-agent/android` skill of the partner-built Zoom plugin for Claude. The skill names multi-window callbacks alongside it and marks those as optional. Applying the URL policy is the last of four items in the skill's integration model.